A skill can be installed, shown as available, or even have its content present in the context of an Office Agent session without registering any use. Content that was preloaded, hook-injected or read as a plain file arrived without an activation, so it is left out. What does register is an explicit invocation, by the model or by a user running the skill's slash command, that reads the skill's instructions into context. This rule governs `distinct_session_skill_used_count` inside `office_metrics`, which the Claude API's `GET /v1/organizations/analytics/skills` (Get Skill Usage) returns to Claude Enterprise organizations holding a `read:analytics` key.